A PHP service whose API key lives outside the Default workspace must not hardcode `default` in the links it logs for Claude Managed Agents sessions. The workspace ID belongs in that position, and the session ID closes the path. The finished link is the session's trace URL.

```php
$workspace = 'default'; // use your workspace ID if the key is not in the Default workspace
$traceUrl = "https://platform.claude.com/workspaces/{$workspace}/agents/sessions/{$session->id}";
echo "Trace: {$traceUrl}\n";
```